Because agents and environments on the Claude API are relatively static, they are best stored as files in the project's repo, using `agents/`, `environments/` and `claude-lock.json`. A developer inspects the resources from a terminal with the Anthropic CLI. Syncing those files can be a manual step or a CI step, and in both cases the command is `ant apply`.